Assemble Pro is a plugin for construction takeoff and estimating, listed in the Claude marketplace among its plugins. The listing names Assemble Pro as the maker, so the plugin and the company behind it share one name. It carries the "Anthropic verified" label in the marketplace. Its field is construction work, covering the takeoff and estimating stages of a job.